**Share needs no Owner approval**

**Share** is the Claude feature that gives a plugin to specific people in your organization. It works on Team and Enterprise plans and applies to a plugin that you created or uploaded yourself. You carry out the share on your own: no Owner has to take part, nothing is published to the organization's library, and nothing goes through review. An Owner can still have sharing between members turned off for the organization or for your role, and in that case you can't add people.